An operations engineer at a food delivery company logs only the HTTP status when his Workspace-editing script fails. He sees a string of 400s and cannot tell them apart.

The Claude API's Update Workspace endpoint (`POST /v1/organizations/workspaces/{workspace_id}`) gives a specific code in the response body, at `error.details.error_code`. His script should log that value next to the status. The codes include:

- HTTP 400: `access_transparency_required`, `external_key_validation_failed`, `external_key_validation_timed_out`, `key_profile_mismatch`, `user_profile_not_found` and `workspace_policy_violation`
- HTTP 403: `sandbox_egress_restricted`
- HTTP 409: `external_key_changed`

Several codes share status 400, which is why the status alone is ambiguous. The list above is not complete, and the endpoint, like any method, can also return the general HTTP errors, so his handler needs a fallback branch as well.